**How `MessageParam` and `BetaMessageParam` are divided**

`MessageParam`, once a single SDK type for Claude API messages of every role, is split by role in the Anthropic SDK versions for API version `2026-10-21`. Its beta counterpart is split in parallel.

| Role | Standard | Beta |
| --- | --- | --- |
| user | `UserMessageParam` | `BetaUserMessageParam` |
| assistant | `AssistantMessageParam` | `BetaAssistantMessageParam` |
| system | `SystemMessageParam` | `BetaSystemMessageParam` |

Requests sent by the SDK keep the same fields and values.